**My personal skills in `~/.claude/skills/` follow me everywhere I use Claude, don't they? Cowork, cloud, scheduled stuff?**

No, several session types never read that folder. Personal skills load for your Claude Code projects on that machine, and other sessions differ:

| Session type | Reads `~/.claude/skills/` on your machine |
| :- | :- |
| Cowork sessions | No |
| Claude Code cloud sessions | No |
| Cloud scheduled tasks | No |
| Desktop scheduled tasks | Yes |

Desktop scheduled tasks load the folder because they run locally on your machine. To reach Cowork or cloud sessions, enable the skill for your claude.ai account. For cloud sessions, committing it to the repository's `.claude/skills/` is an alternative.